Kwame maintained a codebase where certain files were generated from templates. He already had a hook in Claude Code that ran before tools were used, and he wanted it to tell the model something useful at that moment, such as which template a generated file came from. Until then he had pasted such reminders into his prompts.

Claude Code 2.1.9 (January 16, 2026) added support for `PreToolUse` hooks to return `additionalContext` to the model. A `PreToolUse` hook runs before a tool is used, and `additionalContext` is extra information the hook hands to the model.

Kwame changed his hook so that, for generated files, it returned the template reminder as `additionalContext`. The note then reached the model from the hook itself, and he stopped repeating it in prompts.